Vercel MCP, the official MCP server from Vercel, covers three areas of work according to its listing in the Claude marketplace. It lets users search and navigate documentation, it lets them manage projects and deployments, and it lets them analyze deployment logs. The listing describes these capabilities as available "all in one place," meaning a single server handles the documentation, the management tasks and the log analysis.